Four metrics measure the economics of a company's customers in an equity research initiation report. They are net retention rate, churn rates, expansion rates and the ratio of lifetime value to customer acquisition cost, written LTV/CAC. The initiating-coverage skill's report template, which Anthropic publishes in its anthropics/financial-services GitHub repository, groups them under the heading Customer Economics.